**When I create or list memories on Amazon Bedrock, the text isn't in the response. So I assume I have to add `view=full` when I retrieve one too, right?**

No, the default depends on the operation. The `view` query parameter in the Claude API's memory endpoints controls whether a `memory` or `memory_version` includes its `content`. List, create, and update operations default to `basic`, which explains why you saw no text there. Retrieve operations default to `full`. A plain call to the Retrieve a Memory endpoint on Amazon Bedrock therefore returns the memory's `content` with no extra parameter:

```
GET /anthropic/v1/memory_stores/{memory_store_id}/memories/{memory_id}
```

On a retrieve, you only need `view` when you want the opposite, passing `view=basic` to get `content` as `null`.